**Headers for GET /v1/compliance/groups/{group_id}?**

Two request headers are defined for the Claude API's Get Compliance Group endpoint. The first is `anthropic-version`, a string; Anthropic's example request sets it to `2026-10-21`. The second is `x-api-key`, also a string, and it is marked optional, while `anthropic-version` carries no optional marking. The example request leaves `x-api-key` out entirely and passes the compliance API key as a Bearer token in an `Authorization` header:

```bash
curl https://api.anthropic.com/v1/compliance/groups/$GROUP_ID \
    -H 'anthropic-version: 2026-10-21' \
    -H "Authorization: Bearer $ANTHROPIC_COMPLIANCE_API_KEY"
```